`span.model_request_start` signals that model inference has begun in Claude Managed Agents, and on a normal turn it comes after `session.status_running` and before any live-preview event. For a connection previewing `agent.message`, the order is fixed:

```
session.status_running
span.model_request_start
event_start
event_delta (repeated)
agent.message (buffered)
span.model_request_end
```

Here `event_start` announces the upcoming message, the `event_delta` events carry its text fragments, and the buffered message is the final version. A turn that errors or is interrupted may lack the buffered message.